**"Telemetry resource attributes" setting: 255-byte limit**

"Telemetry resource attributes" is the Claude for Government setting, under Config > Compliance and telemetry, that adds a customer's own labels to telemetry records. In a breaking change, release 2026.09.02.1 made it refuse any value longer than 255 bytes. The limit counts bytes, and a space or an accented letter counts as three or more of them. Values saved before the release are checked only when the setting is next changed.